# Design note: the `.git` folder under Claude Code's Bash sandbox

**Context.** Claude Code's Bash sandboxing has the operating system restrict the writes and network hosts of the shell commands Claude runs. The `.git` folder of a repository is only partly closed to those commands.

**What is already restricted.** Sandboxed writes to `.git/hooks` and `.git/config` can fail even inside a working directory. The same is true of other configuration files, including `.claude` settings files, `.mcp.json`, `.zshrc`, `.vscode`, `.idea`, and most of `~/.claude`. A command like `git config user.name "Your Name"` can fail for this reason, and such files are edited by the developer, outside Claude Code.

**Remaining risk.** A sandboxed command can still write to parts of `.git`. If it plants malicious files there, git may write files or run programs outside the sandbox the next time the developer, Claude Code, or CI runs git.

**Option A: auto mode.** Use the auto permission mode together with the regular permissions sandbox mode.

**Option B: block writes to `.git`.** The cost is that git commands that write, such as `git commit`, fail inside the sandbox. In a linked worktree, the folder to block is the main repository's `.git` folder.

Either option lowers the risk. A team that wants Claude to commit from sandboxed commands has a reason to prefer option A, since option B makes those commits fail.

**Outer boundary.** Both options address git data written inside the sandbox. Limiting the tools and commands that run outside the sandbox is a separate measure: run Claude Code (local mode) in a container or virtual machine with a network allowlist.